Workload Identity Federation (WIF) lets a workload authenticate to the Claude Platform with the identity it already has. Anthropic lists these options: an AWS IAM role, a GCP service account, a Kubernetes service account, an Azure managed identity, a GitHub Actions token, and Okta. The list is open-ended, since other OIDC-compliant providers are accepted as well.